# Self Video and Remote Video Compared in the Zoom Video SDK for Windows

The Zoom plugin's Windows Video SDK skill (anthropics/knowledge-work-plugins) gives two options for showing your own camera and recommends one for showing other participants.

| Approach | Whose video | Starting point | Rendering call |
|---|---|---|---|
| Canvas API | Yourself | `sdk->getSessionInfo()` | `subscribeWithView` |
| Video preview | Yourself only | `sdk->getVideoHelper()` | `startVideoCanvasPreview` |
| Canvas API (recommended) | Remote users | User list in `onUserJoin` | `subscribeWithView` |

With the Canvas API, the SDK renders into a window handle that the application passes in. For self video, the code walks from the session to your own user object, and from there to its canvas:

```cpp
IZoomVideoSDKSession* session = sdk->getSessionInfo();
IZoomVideoSDKUser* myself = session->getMyself();
IZoomVideoSDKCanvas* canvas = myself->GetVideoCanvas();
canvas->subscribeWithView(selfVideoHwnd, aspect, resolution);
```

The preview option takes a different route, through `IZoomVideoSDKVideoHelper`. One call starts transmitting and a second renders the preview. It applies to self video only.

```cpp
IZoomVideoSDKVideoHelper* videoHelper = sdk->getVideoHelper();
videoHelper->startVideo();  // Start transmission
videoHelper->startVideoCanvasPreview(selfVideoHwnd, aspect, resolution);
```

Remote participants use the same canvas calls as self video, but the user objects come from the list delivered to the `onUserJoin` callback. `GetCount()` gives the list's length and `GetItem(i)` returns each user:

```cpp
void onUserJoin(IZoomVideoSDKUserHelper*, IVideoSDKVector<IZoomVideoSDKUser*>* userList) {
    for (int i = 0; i < userList->GetCount(); i++) {
        IZoomVideoSDKUser* user = userList->GetItem(i);
        IZoomVideoSDKCanvas* canvas = user->GetVideoCanvas();
        canvas->subscribeWithView(userVideoHwnd, aspect, resolution);
    }
}
```

All three rendering calls take the same kinds of arguments: a window handle, an aspect setting and a resolution.